**Q: A customer asked whether their employees can get our Claude connector without each clicking through an approval screen. Does Claude have anything for that?**

Yes, it's called auto-connect, and it's provided through Enterprise Managed Auth. Normally each user of an OAuth-protected remote MCP server goes through an interactive consent step when connecting. With auto-connect, the organization connects its users with an identity assertion in place of that step. The assertion is signed either by the organization's identity provider or by Claude.

There's work on your side: your authorization server has to support Enterprise Managed Auth, which means accepting identity assertions from the customer's identity provider or from Claude.